**One setting got more cache hits than another**

If `low` enjoyed far more prompt cache reads than `high` on the same Claude API sample, part of the cost gap comes from caching and says nothing about effort. Input spend is then an unreliable basis for ranking the levels. The analyst notes the mismatch and gives most of the weight to what each level spent on output. In an effort sweep, the signal that triggers this adjustment is a material difference in the cache meters.